An approval that has ended and an application that was never approved produce the same wording in Anthropic's Verification Portal. For a company that applied from its software vendor's link to Enterprise Frontier Safeguards, which is in beta, the next move depends on one detail: whether the page states when a new application is allowed. When it does, the company holds off until that time before using **Apply again**; when it doesn't, the company turns to **Contact support**. The status covering both cases is **Not eligible yet**.